**Q: Can code that the agent runs in a Claude Managed Agents session approve its own tool call? Sounds far-fetched, but I want to check.**

It can, given the right credentials. A call that needs approval is decided by a `user.tool_confirmation` event, and the TypeScript reference custom tool loop accepts the first processed one no matter who sent it. A script can send that event itself if it is able to use any of these:

- an API key
- a Claude API access token
- a self-hosted worker's cloud credentials

The preferred defense is to keep all three out of the script's reach. Where that isn't possible, record your user's answer before sending it, and run a call whose `evaluated_permission` is `ask` only when your record allows it.